**How a Linear mention becomes a Claude reply**

The Linear × Claude Managed Agents quickstart lives in `managed-agents/linear` of the anthropics/claude-quickstarts GitHub repository. Claude Managed Agents are agents that Anthropic runs, with server-side sessions, sandboxed tools and an event stream that an app consumes. The quickstart connects such an agent to Linear: a user can `@mention` the agent in a Linear issue, or assign the issue to it, and the answer arrives as a comment.

The server between Linear and Anthropic is called the bridge, and its work falls into two halves. On the way in, a Linear @mention reaches the `/linear-webhook` route. The route calls `sessions.create`, attaches routing metadata to the new session and returns 200. Claude then runs to idle on Anthropic infrastructure.

The way out begins when a `session.status_idled` event arrives at a second route, `/managed-agents/webhook`. The bridge calls `sessions.retrieve`, reads the metadata from the session and posts the reply with `createAgentActivity`.

```
Linear @mention ──▶ /linear-webhook ──▶ sessions.create (+ metadata) ──▶ 200
session.status_idled ──▶ /managed-agents/webhook
   ──▶ sessions.retrieve → read metadata → createAgentActivity
```

What joins the two halves is the session's `metadata`, which holds `linear_session_id` and `linear_org_id`. These two values are the only routing state. The bridge is therefore stateless, with no database and no mapping table between Linear and Claude sessions. The inbound code, `sessions.create` plus the `user.message` with routing metadata, is in `src/agent.ts`. The outbound code is in `src/managed-agents-webhook.ts`, which runs `beta.webhooks.unwrap`, filters by metadata and posts the reply.